**Am I right that the supplier escape chain doesn't write its own entry to the Quality Register?**

Yes. In the Claude for Manufacturing plugin's `supplier-escape-to-alternate-source` chain, the Quality side of the output is the Quality Register. The two quality member skills do the writing: `ncr-writeup` for the nonconformance report step and `root-cause-capa` for the 8D step. Each writes its row and updates the site's register dashboard per `shared/live-dashboard.md`, and that includes the supplier-caused flag. The chain adds no third write. Its Supply Chain page is only offered in the conversation and never becomes part of the register.